# Worked example: validating a new Claude Code plugin marketplace

A maintainer is building the `acme-tools` marketplace, which lists a plugin called `deploy-helper` from `plugins/deploy-helper` inside its own directory.

**The draft.** She starts with `draft.json` in a scratch folder and runs `claude plugin validate ./draft.json`. The name isn't `plugin.json` or `marketplace.json`, and the folder isn't `.claude-plugin`, so Claude Code classifies the file by its fields. Her draft has `plugins` as an array, which is enough to validate it as a marketplace. Having both `plugins` and `owner` would also suffice, as would a marketplace-only field such as `owner` with no plugin-only field such as `author`. Anything else gets plugin manifest checks.

**The move.** She copies the file into `.claude-plugin/` under the same name, and it's now validated as a plugin manifest. That directory treats every file other than `marketplace.json` this way. Renaming it `marketplace.json` selects the marketplace checks, as the name `plugin.json` would select the plugin ones.

**The README.** Validating `plugins/deploy-helper` on v2.1.295 or later prints an `Advice` block, because the README has no install line. The suggested line contains `<owner>/<repo>`. Since the plugin sits inside the marketplace's directory, she validates that directory instead, and Claude Code fills in the source from the `origin` remote of the top-level `.git` directory. With no usable remote, or with a plugin listed from elsewhere such as a GitHub repository, she would fill in the placeholder herself.

**Accepted lines.** She may also write her own: `plugin install` or `plugin i`, spelled `/plugin` or `claude plugin`, followed on the same line by `<plugin>@<marketplace>` or by the name and `--marketplace <source>`.

```text
claude plugin i deploy-helper@acme-tools
/plugin install deploy-helper --marketplace acme/tools
```